During a moving company's quote chat, a slow truck-routing calculation makes sense only after the customer gives both addresses, and it should vanish once a date is booked. The routing job may still be crunching at that moment, and the developer fears losing its answer.

Mid-conversation tool changes, a beta feature of the Claude Messages API, work together with async tools here. A custom tool that a `tool_addition` block defines can have async calls, so the routing tool can appear late and still run in the background. A `tool_removal` block withdraws it, yet a call to it keeps accepting late results, meaning results sent after the call's first answer. Two cautions apply. The wait tool must be available after the last message of any request with a running or late result, or it returns a 400 error. On a message thread, expect `thread_not_found` for such a tool's running and late results.